A Zoom developer does not have to commit to one style of OAuth scope for an app. A request like `scope=meeting:read user:write:admin meeting:write:invite_links:admin` holds both kinds: the first two entries are Classic scopes and the last is a four-part Granular scope. The Zoom plugin in the anthropics/knowledge-work-plugins repository confirms in its scopes architecture guide that both types may be requested together in one app.